An app sends a message to a Claude Managed Agents (beta) session, connects to the event stream a moment later, and never sees the session's first status change. The cause is the ordering. Events emitted in the gap between the send and the connection, fast status transitions among them, are not delivered on a stream that opened afterward. They are missing from that stream only: the app can still read them by listing the session's events, which is `GET /v1/sessions/{id}/events`. Opening the stream before sending avoids the gap in the first place.